**Is validating a plugin in the terminal enough?**

*Added a remote MCP server to my plugin's `.mcp.json`. How do I check it before rolling it out on Claude Desktop on 3P?*

Do two checks. First, validate from your terminal, pointing at the plugin's own folder:

```bash
claude plugin validate <plugin-folder>
```

Second, try the server inside Claude Desktop. The app runs its own version of Claude Code, and that version can skip an entry that your terminal's version accepts. This failure is easy to miss, because a skipped server still appears as a connector in the app even though Claude can't use it. Seeing the connector listed doesn't prove that it works, so confirm that Claude can actually use the server.